An online bookshop owner groups her orders by country and gets four separate lines that all mean the United States. She suspects other mismatches are hiding in the same export. The consistency checks in the `/explore-data` skill, part of the data analyst plugin in Anthropic's knowledge-work-plugins repository, name five kinds for Claude to look for. Value format inconsistency is her exact problem: one concept written as "USA", "US", "United States" or "us". Type inconsistency covers numbers stored as strings and dates in various formats. Referential integrity problems are foreign keys, meaning ID columns pointing to another table, that match no parent record. Business rule violations include negative quantities, end dates before start dates, and percentages > 100. Cross-column inconsistency appears when two fields disagree, such as status = "completed" while completed_at is null. She can upload the file and run `/explore-data` on it.